A junior account executive at an agency has been handed a cosmetics brand's Instagram advertising. Browsing a Claude plugin's contents, he sees parts named for Facebook, LinkedIn, Pinterest and Snapchat, finds nothing named for Instagram and worries that his channel is missing.

His channel is covered. The Windsor.ai for Social Ads plugin includes platform skills, each devoted to analyzing and managing the ads on one platform through Windsor.ai:

- `facebook-ads` is for Meta Ads, covering both Facebook and Instagram ad placements.
- `linkedin-ads` is for LinkedIn Ads.
- `pinterest-ads` is for Pinterest Ads.
- `snapchat-ads` is for Snapchat Ads.

Instagram placements belong to Meta Ads, so `facebook-ads` is the skill that applies. Its description says it is used when someone asks about their Facebook Ads or Meta Ads performance, including campaign, ad set or ad metrics.